**Install name and command defaults for a Claude Enterprise MCP tunnel**

The name `mcp-tunnel` is the default that Helm commands use when applying a change to a Claude Enterprise MCP tunnel, together with the file `values.yaml`. Docker Compose commands run in the install's deployment directory. These rules hold unless a step says otherwise. When an install has another install name, that name replaces `mcp-tunnel` in each step and command, related procedures included. With the default name, a rollout check reads:

```bash
kubectl -n mcp-tunnel rollout status deployment/mcp-tunnel
```